A lawyer who has just installed the litigation-legal plugin from Anthropic's anthropics/claude-for-legal repository needs a way to record how the practice calibrates risk, what its dispute landscape looks like and what house style it follows. The same need comes up when an existing profile has to be redone or when the available integrations should be checked again. One setup interview handles all of these cases and saves its results as the practice profile CLAUDE.md. That interview is the `cold-start-interview` skill, invoked by typing `/cold-start-interview`.